**Q: In the math-olympiad plugin's heuristics, what is gained by removing a hypothesis or by starting from the conclusion?**

A: These are two of Pólya's moves, as described in the `solver_heuristics.md` file of Anthropic's math-olympiad plugin. "Drop a condition" means relaxing one hypothesis and checking whether the result becomes trivially false, and where. That location is often the key step of the proof, since it is the point where the condition is load-bearing.

"Work backwards" begins with the statement to be proved. The solver asks what would imply it, then what would imply that, and keeps going. If the chain reaches something that can be proved directly, the solver has the proof in reverse order.